People approach the Model Context Protocol (MCP) project with different aims, and each aim has a matching path. Someone who wants to work alongside others can join a Working Group or Interest Group. Someone with an idea for the specification, or an opinion on another person's idea, can open or comment on a Specification Enhancement Proposal (SEP). A group that wants to try an extension before a formal SEP can start an experimental extension. Anyone ready to improve the specification, SDKs, or tooling can contribute directly. These are the four ways to participate listed in the MCP roadmap.